The NIH-FDA Phase 2/3 clinical trial protocol template suggests several exclusion criteria to consider in Section 5.2: pre-existing conditions or concurrent diagnoses, concomitant use of other medications or devices, known allergies, and other factors that would cause harm or increased risk to the participant or close contacts, or that would preclude the participant's full adherence with or completion of the study. It adds that additional criteria should be included as appropriate for the study design and risk. The template is part of the clinical-trial-protocol skill in Anthropic's anthropics/healthcare repository.